**Seeing the Claude Code session survey less often, or not at all**

To adjust how frequently Claude Code asks "How is Claude doing this session?", put a probability between `0` and `1` in the settings file under `feedbackSurveyRate`. To stop this session quality survey completely, first check whether `DO_NOT_TRACK`, `DISABLE_TELEMETRY`, or `CLAUDE_CODE_DISABLE_NONESSENTIAL_TRAFFIC` is already set, because each of them disables it. If none is, the dedicated switch for the survey is:

```
CLAUDE_CODE_DISABLE_FEEDBACK_SURVEY=1
```